**Server-side fallback and its two alternatives**

Server-side fallback (beta) has the Claude Messages API rerun a refused request on another model. Two other approaches cover the situations where it doesn't fit.

- **Client-side fallback:** for when the SDK should perform the retry, or when the model or platform isn't supported by server-side fallback.
- **Retrying the refused request on another model:** for when the app's own logic decides which model to use.

A request can't combine `fallbacks` with the client-side fallback middleware.